**Q: I'm writing a transport layer for a Model Context Protocol (MCP) implementation. Is there one type that covers everything I might read from or write to the connection?**

Yes. In the MCP 2026-07-28 schema, that type is `JSONRPCMessage`. It refers to any valid JSON-RPC object that can be decoded off the wire or encoded to be sent, so it describes both incoming and outgoing traffic. It is a union of three types:

```ts
type JSONRPCMessage =
  | JSONRPCRequest
  | JSONRPCNotification
  | JSONRPCResponse;
```

A `JSONRPCRequest` expects a response, a `JSONRPCNotification` does not expect one, and a `JSONRPCResponse` answers a request with either a result or an error. Every valid message your transport decodes or encodes is one of those three kinds.